**Bit puzzled. My key removes projects in one of our organizations, but for a project in another the Compliance API says "Your API key can delete this kind of..." and gives no error code. Is the response malformed?**

It is an expected response. On a delete of a project in the new projects experience, or of one of its files, a 403 can arrive with no error code and a message that begins `Your API key can delete this kind of`. It means that the key can delete only in its own organization, and that organization does not hold the project. Resend the request with a key that covers only the project's organization. The same 403 can also come after an earlier call deleted the project, so check whether the project is already gone.